A `content_sha256` precondition makes `memories.update` conditional in a Claude Managed Agents memory store (public beta, text files kept across sessions). The `precondition` object names the type and carries the hash of the memory as it was previously read, taken from `mem.content_sha256`. In the Python SDK:

```python
client.beta.memory_stores.memories.update(
    mem.id,
    memory_store_id=store.id,
    content="CORRECTED: Always use 2-space indentation.",
    precondition={"type": "content_sha256", "content_sha256": mem.content_sha256},
)
```